A CAD model can fail quietly: some geometry comes out, yet it is not the shape the applied parameters describe. Later steps have no signal that the result is wrong, which makes this worse than a failure that announces itself. To catch it, Claude checks every variant for an error-free regeneration and only then marks it successful. The check is an instruction in the design-space-explore skill, which belongs to Anthropic's Claude for Manufacturing plugin.